**Worked example: four requests and how tax-prep handles them**

Tax-prep, in Anthropic's small-business plugin (repository anthropics/knowledge-work-plugins), chains two skills. `month-end-prep` establishes that the books are closed and reconciled, and `tax-season-organizer` then uses the closed numbers for a quarterly estimated payment or a year-end 1099-NEC contractor list and accountant packet.

**Request 1: "How much should I set aside?"** The wording is one of the skill's listed triggers, along with "quarterly taxes," "estimated tax payment," "1099s," "1099-NEC," "W-9s," "year-end tax prep" and "get my books ready for my accountant." A hint of an approaching tax deadline also qualifies, and so does a net profit or year-to-date income question that sounds like worry about a tax bill. The full chain applies.

**Request 2: the owner wants an estimate and says the period's books are already closed.** This goes straight to `tax-season-organizer` instead of through tax-prep.

**Request 3: "Get my books ready for my accountant," from a business outside the US.** The skill has Claude read `Country` in the `## Business context` block before Step 1. Because the math is US federal, Claude is to note that in one line, close the books and hand over the closed-books packet. It produces no US estimate or 1099 list and skips the US calculation.

**Request 4: "Quarterly taxes," with eleven uncategorized transactions totalling USD 6,800.** The gate before Step 2 applies, so no calculation starts until the books in scope are settled. Claude is to list the open items and their effect, which in the skill's sample is an estimate that could be off by roughly USD 1,500 either way. Should the owner choose to proceed, the deliverable carries those items as a stated assumption rather than a footnote.